**`source.zoom.us`**

`source.zoom.us` is the CDN domain that serves the Zoom Video SDK for Web, and some networks and ad blockers can block it. In managed environments, the Zoom plugin for Claude prefers allowlisting the domain. Mirroring or self-hosting is a fallback to consider only if it is permitted and versions can be kept in sync. The fallback downloads the script and serves it locally:

```bash
curl "https://source.zoom.us/videosdk/zoom-video-1.12.0.min.js" -o public/js/zoom-video-sdk.min.js
```

```html
<script src="js/zoom-video-sdk.min.js"></script>
```

The local copy has to be updated when new SDK versions are released.